**Saving a file from an MCP App to the user's device**

Suppose a shopping list app running in Claude has an export button, and a click should leave the user with a CSV copy of the list. An MCP App (the interactive UI of an MCP server) can do this for files such as CSV exports and images. The work happens in a view, meaning a single rendered instance of the app's UI: its script passes the file's contents to `app.downloadFile`, available from version 1.1.2 of `@modelcontextprotocol/ext-apps`. Claude asks the user to confirm first. Because downloads aren't offered in every place a view appears, the script checks for support before showing the button.